**Q: To use the internal-investigation skill in the employment-legal plugin, I just call it by name like any other command, right?**

No. The internal-investigation skill in Anthropic's claude-for-legal repository is not invoked directly. Its frontmatter switches that off:

```yaml
name: internal-investigation
user-invocable: false
```

It is a shared reference framework that five commands load: /investigation-open, /investigation-add, /investigation-query, /investigation-memo and /investigation-summary. You use one of those, and the command brings in the framework for the investigation log, document processing, source coverage tracking, Q&A, memo drafting and audience summaries. To start a new matter, for example, you run `/employment-legal:investigation-open`.